For plugin hooks that need to draw in the Claude Code interface, write them as JavaScript functions that execute within Claude Code itself. Put the functions in a module file, then name that file in the plugin's `hooks/hooks.json` under the key `modules`. No separate declaration file is involved, since ordinary hooks live in that same file. A plugin built with such a module is known as a mod.